A surf-report app calls Claude from three places: a morning forecast writer, a push-notification shortener, and a chat helper. The developer wants all three to run the model in one chosen geography, and so far has only left a comment in the code hoping that they do.

On Claude Platform on AWS, the control for this is the `inference_geo` parameter. Setting it pins inference, the step where the model computes its response, to a specific geography.

The parameter is set for each request, which shapes how the fix should be written. Adding it to the forecast writer covers only the forecast writer's calls. A tidy approach is to route all three features through one shared request-building function that always includes `inference_geo`, so a fourth feature added later carries the parameter as well.